A proposal for a spreadsheet-formula helper on the Claude API claims that the app "often picks the wrong range". The developer spends twenty minutes hunting for a run that shows it.

In eval hill-climbing, the analyzer subagent that proposes a change must make its evidence checkable. For every trace it cites (a trace is the saved transcript of one rep, or repeated run, of a case), it quotes the relevant lines verbatim and appends the file path:

```
<vN>/traces/<case_id>_rep<k>.json
```

If the full viewer built `report.html`, the analyzer also adds a deep link that opens that exact rep with one click:

```
report.html#tab=transcript&ex=<case_id>&cmp=<vN>&rrep=<k>
```

When the report was not built by the full viewer, the link is left out, and the verbatim quote and trace path are the evidence.